**Code review question: someone added `betas=["compact-2026-09-04"]` to our Python calls. Is that just a version pin for the SDK?**

It is a beta header. Beta headers give you access to experimental features and new model capabilities before they become part of the standard Claude API. The value `compact-2026-09-04` is the one required for keep-tail compaction, which summarizes a conversation's older turns and sends recent ones word for word after the summary. The Python SDK takes it in the `betas` argument:

```python
response = client.beta.messages.create(
    model="claude-opus-5-6",
    max_tokens=8192,
    betas=["compact-2026-09-04"],
    messages=history,
)
```

Keep it on both the compaction request and the request that continues from the summary. The feature works on select models only, and on Amazon Bedrock (bedrock-runtime) the beta goes in the InvokeModel request body.